**First week on the team, and I'm supposed to gather real examples for testing our Claude feature. Who do I ask, and for what?**

Ask two things. First, find out where production transcripts or logs are kept and whether you may pull a sample. Typical homes are Datadog, a database, S3 or a logging endpoint. Confirm that no retention policy or PII problem blocks the data before you pull it.

Second, ask whether a tracker or channel exists where bug reports, support tickets and "this went wrong" examples collect. Logs are the highest-fidelity source of eval inputs for a Claude app, but the cases that someone actually complained about are often the most valuable ones in the set.